"If this assistant decides to delete a folder or run a script, does anyone get asked first?" A lab manager raises the question before letting her postdocs use an AI agent on shared machines.

In Claude Science, a human-approval broker gates thirteen action kinds. Anthropic's list includes code execution, network grants, host file access, deletions, MCP tool calls (calls to connected tool servers), remote compute dispatch, and skill persistence. Each request surfaces as a single approval card with three ways to allow it: once, for this project, or always.

A postdoc could allow code execution for the current project and grant a deletion only once. If someone picks "always" and later reconsiders, the choice can be undone, because every decision can be reviewed or revoked from one permission screen.